**Tax Season Organizer: the weightiest parts of the 1099 package**

Anthropic's `tax-season-organizer` skill, in the small-business plugin, says two parts of its year-end 1099 prep package carry the most weight. The first is the missing-W-9 action list, because missing W-9s block filing and the deadline is January 31. The second is the payment processor note. A contractor paid only through PayPal or Stripe may already be getting a 1099-K, and the accountant has to decide whether a 1099-NEC is also needed. The package's full structure is defined in the skill's `reference/output-formats.md`.